Gustavo, a freelance developer, titled his pull request to Anthropic's Rust SDK "some fixes". He also believes that his change could break existing users and wants to flag it in the title.

In anthropic-sdk-rust, the `CLAUDE.md` says commit subjects and PR titles follow Conventional Commits, with forms such as `feat(scope):`, `fix(scope):`, `chore` and `docs`. The file gives this example of such a subject:

```
fix(client): close the socket on timeout
```

A `!` or a `BREAKING CHANGE:` footer marks the release as breaking, which means a major version, or a minor one below 1.0. Only a maintainer adds one. Gustavo rewrites his title with a type and a scope, leaves both breaking markers off, and calls out the behavior change in the PR description.